**Q: How do I make PR Steward leave my PR alone? Ideally my future ones too.**

Those are two separate controls. For a single GitHub pull request, either remove the `claude-pr-steward-watching` label or post this comment:

```
@claude stop
```

For pull requests that you open later, go to **PR Steward** in **Settings > Code** on claude.ai, at https://claude.ai/settings/claude-code#pr-steward. There you can turn PR Steward off or limit it. That setting covers your later pull requests, so use the label or the comment for one that PR Steward is already watching. PR Steward, the agent that pushes fixes for failing checks, conflicts, and review feedback, is in public beta on Claude Team and Enterprise plans.